A fitness app's coaching feature runs on Claude with packaged know-how for strength plans, running plans and stretching. A developer finished a cycling package, tested it in an empty project, got clean results, and asked to ship.

Half of the testing is still missing. These packages are Agent Skills, and the test stage before production calls for evaluations in two setups. In isolation, the Skill is loaded alone. In coexistence testing, it is loaded alongside the existing Skills.

Before approval, the team verifies triggering accuracy (activation on the right queries and not on unrelated ones), output quality, and the absence of regressions across the active Skill set. The last item reaches beyond the new arrival: with cycling loaded, the strength, running and stretching Skills must do as well as they did before. Production approval waits until those checks pass.